A bug that both translations got wrong surfaced in Run 1's bakeoff, and it would otherwise have been copied through the entire translation fan-out. Anthropic's Claude Code Migration Kit cites that result to justify an exercise whose code is discarded: `[3]` real files are translated twice, both versions are thrown away, and only changes to the rulebook are kept. The exercise runs as a workflow ahead of any fan-out and is defined in `prompts/03-stress-test.md`.